**Two siblings, two free courses**

Rosa plans conferences, and her jobs on the computer rarely finish in one step. Her brother Mateo is a junior developer who wants to bring Claude into his daily coding. Both have finished the Claude Academy course Claude 101, have no training budget, and want to know what to study next.

For Rosa, the product to learn is Claude Cowork, Claude's desktop companion for multi-step work. The free course "Introduction to Claude Cowork" teaches how to use it. For Mateo, the match is "Claude Code in Action", a free course on using Claude for development workflows. Claude Code is one of the ways to work with Claude, Anthropic's AI assistant, beyond claude.ai. Choosing between the courses depends on the work: multi-step desktop tasks point to the Claude Cowork course, and software development points to the Claude Code course.